One long shell script holds everything about the trend-scanning bot at a pharmacy-inventory company: its instructions, its model, its timer and its opening request. Changing the run day means scrolling past pages of prompt text.

The Field monitor quickstart for Claude Managed Agents, a template that scans software blogs and writes a weekly what-changed brief, separates those concerns into two files. `agent.md` defines the agent. Its frontmatter carries the name, description, model, MCP servers, tools and metadata, and its body carries the instructions. `deployment-weekly-field-digest.yaml` defines when and how the agent is run: which agent and environment to use, the vault list, the first message, the cron schedule and the budget.

With that split, a new run day is an edit to the deployment YAML, while a stricter rule about what counts as news is an edit to `agent.md`.